The Python method `runner.append_messages()` is how an edited tool result enters the conversation in the Claude API's beta tool runner, the SDK helper that executes tools and manages the message history. Give it two arguments: the assistant message from the loop, then the tool response you obtained from `runner.generate_tool_call_response()` and changed. Making this call prevents the runner from auto-appending the original result.

```python
for message in runner:
    if message.stop_reason == "tool_use":
        tool_response = runner.generate_tool_call_response()
        if tool_response is not None:
            # edit tool_response here
            runner.append_messages(message, tool_response)
```